**Q: Which parts of the Antwork audit look at when I post and at how much engagement I get?**

Two read-only analysis agents in the Antwork social-media plugin for Claude handle those areas. The `antwork-cadence` agent owns the Cadence & Timing dimension: posting frequency, gaps and clustering, whether posts hit the preferred posting times, and the scheduling backlog. Engagement belongs to `antwork-performance`, which owns the Performance dimension and is invoked by the `antwork-audit` skill. It covers engagement totals, trends over time, top and bottom posts, and which platforms convert.